**Side by side: plain streaming and the beta streaming tool runner (Claude API, Go SDK)**

Go programs can stream Claude's output through a plain message stream or through the streaming tool runner. The runner is a beta helper for requests that involve tools: it assembles every message and executes the tool calls in it, which spares the application that work.

| | Plain stream | Streaming tool runner (beta) |
|---|---|---|
| Entry point | `client.Messages.NewStreaming` | `client.Beta.Messages.NewToolRunnerStreaming` |
| Request type | `anthropic.MessageNewParams` | `BetaMessageNewParams` |
| Reading text | type switches ending at `anthropic.TextDelta` | `event.Delta.Text` |
| Finished message | `message.Accumulate` on each event | `runner.LastMessage()` |

**Namespace and types.** The first two rows go together. A plain stream stays outside the beta namespace and uses the non-beta request type. The runner lives under `client.Beta` and takes the beta request type.

**What a plain call returns.** `NewStreaming` is given a context, for instance `context.Background()`, followed by the request. It yields a single value, the stream, and any error is fetched from `stream.Err()` after iteration.

**Text.** A plain loop has to establish by type switch that an event carries a text delta, meaning a newly produced piece of text. The runner's loop can print `event.Delta.Text` for every event with no switch at all, since the field is empty whenever the event is of another kind.

**The complete reply.** With a plain stream, building the message is the caller's job: each event goes into an `anthropic.Message` through `message.Accumulate(stream.Current())`. The runner does this assembly on its own, and `runner.LastMessage()` returns the last message that it built.